Nine headings hold the settings that a user gives the scheduled Slack-briefing agent in Anthropic's daily-brief quickstart. Who the brief is for goes under Reader, where it is posted under Destination, and what gets read under Sources. Length and Mentions govern how the brief is written. Retired topics, Exclusions and Temporary rules come next, and Stop condition closes the list. The document laid out this way is `preferences.example.md` in `managed-agents/daily-brief` of the anthropics/claude-quickstarts repository.